In a marketing agency's paired Slack workspace, one client channel behaves oddly: mentioning `@Claude` brings either a notice or silence, while neighboring channels get normal answers. Hugo, the admin, notices the channel's version reads **Legacy (disabled)**.

That label is the earlier Claude in Slack app, which is retired. In a workspace paired with a Claude organization, a mention in a channel still set to **Legacy (disabled)** gets a notice or no reply. To bring the channel onto Claude Tag, Hugo opens its page under **Claude's access > Channels**, goes to the **Advanced** tab, and sets **Claude Tag version** to **New**. If the channel inherits its setting, changing it on the channel isn't the fix; he sets **Claude Tag version** to **New** on the **Advanced** tab of the workspace's page instead.